**`query()` in the Claude Agent SDK as an agentic loop**

`query()` in the Python Claude Agent SDK runs a whole agentic search from one call. In the Claude Cookbook vulnerability detection agent, a notebook that hunts memory-safety bugs in C source, the find step calls it once, and Claude Code carries out the explore-read-reason loop on its own with the built-in `Read`, `Grep` and `Glob` tools.

```python
query(prompt=FIND_PROMPT, options=find_options)
```

`FIND_PROMPT` is the task text and `find_options` is a `ClaudeAgentOptions` object that allows those three tools. The same step on the raw Messages API would need a hand-written `while stop_reason == "tool_use"` loop and custom file tools.